**What Create Tunnel does on each call**

Create Tunnel (`POST /v1/tunnels`) in the Claude API allocates a fresh hostname and provisions an MCP (Model Context Protocol) tunnel. The call is not idempotent: sending the same request a second time produces another tunnel with a new hostname instead of returning the first one. The endpoint is part of the Tunnels API, a research preview that requires `anthropic-beta: mcp-tunnels-2026-06-22` and may change without a deprecation period.